**Q: We're bulk-updating marketplace defaults while another job modifies plugins through the Claude Plugins API. Each endpoint gets its own rate limit bucket, so they won't collide, correct?**

They can collide. The Update Plugin Marketplace endpoint (`POST /v1/organizations/plugin_marketplaces/{marketplace_id}`) is limited to 60 requests per minute per organization, and that budget isn't reserved for this endpoint. Every Plugins API request that creates, changes or deletes something draws from the same 60 per minute. If your other job sends 40 such requests in a minute, your marketplace updates have 20 left. Pace the two jobs together against that single organization-wide figure. The Plugins API is available only to Claude Enterprise organizations, and not to those with HIPAA readiness enabled.